**Q: I'm charting daily spend from the Claude Enterprise cost report. I assume days with no activity get skipped, so I need to fill the gaps and sort the days myself?**

Neither step is needed. The `data` array from `GET /v1/organizations/analytics/cost_report` contains one time bucket for every `bucket_width` interval, ordered oldest first. An interval with no data still gets a bucket, and its `results` list is empty. A page holds at most `limit` buckets, so a longer range can take several pages. Each bucket has RFC 3339 boundaries: `starting_at` is inclusive and `ending_at` is exclusive.

The endpoint is a legacy report for Claude Enterprise organizations and requires the `read:analytics` scope. For a new integration, use `GET /v1/organizations/analytics/cost`.